An IT administrator at a school wants staff to reach only two of the district's agents. She types both IDs into the settings with a space between them, and now the server refuses to start.

The setting is `ALLOWED_AGENT_IDS` in the TypeScript MCP server for Claude Managed Agents (anthropics/claude-quickstarts, `managed-agents/mcp-server-typescript`). It is an allowlist that narrows the server to the agents it names, and it must be a comma-separated list of `agent_…` IDs. A typo or a stray space-separated value makes the server stop with `ALLOWED_AGENT_IDS has an entry that is not an agent ID`. Stopping is intended, so that a typo can't pass for a working allowlist. Her fix is to separate the two IDs with a comma in `.env` and check each one for typos.